Say Claude, running as an agent on the Claude API, reads a configuration file, a teammate then saves changes to it, and Claude tries to write an update based on the older contents. If that update goes through bash, the rule against writing to a changed file can't be enforced. Refusing the write takes a staleness check, which compares against Claude's last read, and the place for that check is a dedicated `edit` tool.